srt-proxy, the HTTP proxy that Anthropic's Sandbox Runtime runs for an embedding host, accepts only on the socket the host handed in. TLS termination opens nothing else. A CONNECT tunnel's TLS runs in the proxy's process, on the tunnel's own socket, and the decrypted connection goes to an HTTP server that never listens. As a result, no other process on the host can connect to a tunnel or reach its decider (the process that rules on requests), its credentials or its TLS state.